**What `code-architect` returns**

The `code-architect` agent in Anthropic's Feature Development Plugin designs feature architectures, and its output consists of five items:

- the patterns and conventions it found
- an architecture decision with rationale
- a complete component design
- an implementation map with specific files
- a build sequence with phases

It produces these when Phase 4 of `/feature-dev` launches it automatically, and it can be invoked manually as well.